Requests with the advisor tool, a beta feature of the Claude API, are validated on their model pair. The executor is the request's top-level model, and the advisor is the model named in the tool definition. The advisor must be >= the executor, and an invalid pair returns 400. A valid example uses `claude-sonnet-5-6` as executor with `claude-opus-5-6` as advisor.